**Q: We renamed a GitHub repo last month. Will the Claude Tag bundle repositories endpoint still show the old name? Also, are the lists in the order we added things?**

Neither is the case. Get Bundle Repositories, the beta Claude API endpoint at `GET /v1/organizations/claude_tag/bundles/{bundle_id}/repositories`, reports repositories by their current names. Every entry in `repositories` (write access) and in `read_only_repositories` (read-only access) is spelled the way GitHub spells it now, so your renamed repository appears under its new name.

As for order, each of the two lists is sorted by code point after lowercasing. Capital letters in a name therefore do not affect where it lands, while the entry itself keeps GitHub's spelling.